# Memo to a new teammate: our user profile work on the Claude API

You're joining the project that adds user profiles to our Claude integration, so here is the background.

We serve many end customers from one organization. User profiles give Anthropic a way to separate each customer's API traffic from every other customer's and from our own. If Anthropic takes a safety enforcement action, such as a restriction or a ban, it can then land on a single user profile rather than on the entire organization. We can create and use these profiles without handing Anthropic identifying information about the customer.

The unit is the end customer. A company of fifty people gets one user profile, and requests for any of those fifty carry the same ID. Traffic that is our own usage needs no profile at all.

The work itself has four steps:

1. Call `POST /v1/user_profiles` once for each end customer.
2. Keep the opaque `uprof_` ID from the response.
3. Include that ID on every request made on the customer's behalf.
4. Check that the customer's requests really carry it.

If we ever reach Claude through a cloud platform, read up on it before creating anything: the platform decides which organization holds the profiles and how the IDs get sent.

You don't have to write all of this by hand. The Claude API skill that ships with Claude Code has a `user-profiles` subcommand. Run `claude update`, open Claude Code in the repository that builds our requests, and enter:

```text
/claude-api user-profiles
```

It shows a plan and edits code only once you approve it. It also asks permission before sending API requests to test its changes. Get an engineer to review the result. The new code sends no IDs until someone turns on the setting named in the subcommand's final report.